Oleksandr took a shortcut in his fitness-plan widget for Claude: every copy records the time it loads, and the latest load time wins. It passed every test in a fresh chat. Then he reopened last week's conversation, scrolled up, and the oldest plan declared itself current.

Client mount time doesn't reflect tool-call order. When a user reopens a stored conversation, Claude lazy-mounts widget cells as they scroll into view. An older widget can therefore mount after a newer one, and it would rank as newest in an election based on client timestamps.

For this reason, MCP App instance supersession takes its election key from the server. Oleksandr's tool handler should return a `{createdAt, seq}` pair, server wall-clock time plus a monotonic counter, in the tool result's `structuredContent`. The widget copies then compare those values over `BroadcastChannel` and ignore their own load times.